A yarn retailer is tagging 130,000 knitting patterns by difficulty with Claude. The developer plans to send everything in one upload and leave the answers on Anthropic's side until the site redesign starts in two months. Both halves of that plan run into a limit of the Message Batches API, the Claude Platform feature that processes Messages API requests asynchronously.

The first limit is size. One batch holds up to 100,000 requests or 256 MB, so 130,000 patterns need at least two batches, and each one must also stay within 256 MB.

The second limit is time. Results are available for 29 days, counted from the batch's creation. Two months is well past that window, so the developer should read the output with `client.messages.batches.results(id)` in the TypeScript SDK once each batch has ended and save it in the retailer's own database.